Overnight, a data engineer named Ingrid leaves Claude Code working through a migration with nobody watching. If the job hits a usage limit and that limit is then lifted early, she wants the run to pick up on it before the scheduled reset time arrives.

Her setup uses unattended retry mode, known by the variable `CLAUDE_CODE_RETRY_WATCHDOG`. Claude Code 2.1.305 added a companion variable:

```
CLAUDE_CODE_RETRY_WATCHDOG_USAGE_LIMIT_RECHECK_MS
```

Its purpose, as the changelog puts it, is to let unattended retry mode notice "a usage limit that was lifted before its reset." Ingrid sets this variable alongside `CLAUDE_CODE_RETRY_WATCHDOG` on version 2.1.305 or later, since the new variable serves that retry mode.